**Keeping the books in Claude, with review before saving**

A business or an accountant who wants to work on the books without leaving Claude, and to look over changes before they are saved, can do so through two plugins from Intuit. One is the QuickBooks plugin and the other is the Accountant Suite plugin. Both serve the same purpose: managing books in Claude, with a chance to review edits ahead of saving them.